**Letting a second turn see the first turn's work**

When threat modeling runs as a draft turn followed by an interview turn, the interview can see the draft's tool results without the code being sent again, provided both turns share one session. The pattern in the Python Claude Agent SDK is to send, read, send and read on a single client:

```python
async with ClaudeSDKClient(options=tm_options) as tm_agent:
    await tm_agent.query(BOOTSTRAP_PROMPT)
    async for msg in tm_agent.receive_response():
        ...
    await tm_agent.query(INTERVIEW_PROMPT)
    async for msg in tm_agent.receive_response():
        ...
```

The Claude Cookbook vulnerability detection agent (April 22, 2026) builds its threat model this way with `ClaudeSDKClient`.